A retail chain's finance team already queries sales tables in BigQuery every week, and now they want to ask Claude about those tables. Darnell, who administers the company's Google Cloud, figures their existing data permissions are enough. The company deploys Claude Desktop on third-party inference.

The connection runs through Google's BigQuery MCP server, a remote server that lets Claude work with BigQuery data, and it needs two preparations in Google Cloud. First, Darnell enables the BigQuery MCP server in the project that holds the BigQuery data. Second, he grants every user the **MCP Tool User** role:

```
roles/mcp.toolUser
```

That role goes together with the BigQuery roles each person's queries need, so a finance analyst ends up with both. Google's guide "Use the BigQuery MCP server" covers enabling the server and granting the roles.